**How to dismiss a question from Claude with one key in Claude Code's vim mode**

Vim mode is turned on with the Editor mode setting in `/config`. It governs the text input itself (cursor movement, modes and motions) and works independently of keybindings, which govern component-level actions such as submitting a message or toggling todos. Most Ctrl+key shortcuts pass through vim mode and reach the keybinding system.

With vim mode on, Escape does not immediately cancel a question from its `Other` row, the free-text answer. Each time the row gains focus it begins in INSERT mode, unless screen reader mode is active. Escape then moves the row to NORMAL mode or discards a half-typed vim command, and another Escape in NORMAL mode cancels the question.

To cancel in a single press:

1. Run `/keybindings` to open `~/.claude/keybindings.json`.
2. Choose a key that uses Ctrl or Alt. A plain letter or digit is typed into the `Other` row and never reaches your bindings.
3. Bind that key to `select:cancel` in the `Select` context:

```json
{
  "bindings": [
    {
      "context": "Select",
      "bindings": {
        "ctrl+q": "select:cancel"
      }
    }
  ]
}
```

4. Save the file. Claude Code applies the change without a restart.
5. Press Ctrl+Q in the `Other` row of a question where you select one option. The question closes in INSERT mode and in NORMAL mode alike.

Two cases are excluded. The bound key does not cancel a question that lets you select several options, and it does not cancel in screen reader mode. Use Escape in both.